Keeping a temp table, or a setting like `SET search_path` or `SET statement_timeout`, alive across several Redshift Data API calls requires those calls to share one connection. Anthropic's claude-tag-plugins redshift-api reference describes doing this with a session, identified by a `SessionId` that each follow-up call passes. The connection fields are implied by that ID and can be left out:

```json
{"SessionId": "...", "Sql": "SELECT * FROM tmp"}
```

The ID is returned by an `ExecuteStatement` or `BatchExecuteStatement` call that includes `SessionKeepAliveSeconds`.